**Q: I'm fairly new to this. My agent just uses my login and it works fine, so why would agents need a special authorization standard like WAG?**

Your setup is the case that already works. Anthropic's announcement of Workload Authorization Grant (WAG) argues that authorization today often assumes a human stands behind each request. When an agent serves one person, it can use that person's sign-in, and the assumption holds. It breaks down once an agent works for a whole team or organization. Agents in that position often end up relying on a shared API key or a service account. WAG, an open standard built on OAuth, addresses that situation by giving each agent a credential of its own.